The Zoom plugin's Video SDK Flutter preflight runbook (anthropics/knowledge-work-plugins) includes a fast decision tree that links symptoms to probable causes. Its entry for "Media state stuck" points in two directions. One is an issue with how event listeners are bound or ordered. The other is a permission or device problem. The runbook's lifecycle order places listener registration in the first step, together with SDK initialization.